Jonas, an engineering manager, merged the bug fix yesterday afternoon, yet the error still shows as unresolved on his team's tracker. He wonders whether the link between the pull request and the issue broke.

According to the Sentry autofix quickstart in anthropics/claude-quickstarts, this is normal. The pull request carries a line such as `Fixes SHOP-1A`, but Sentry resolves the issue on the next release that contains the fixing commit, and a merge alone does not do it. A merged pull request can therefore leave the issue open.

Jonas has two ways to close it. He can create a Sentry release with commits associated, so that the release contains the commit, or he can resolve the issue by hand.